For running agentic PDLC, meaning agent-driven product work that stretches from strategy through to outcomes, the Claude marketplace lists a plugin that draws on a live operating context. The range it claims starts with strategy, insights and investments, continues through products, portfolio and roadmaps, and finishes with delivery and outcomes. That plugin is Dragonboat, and its page is claude.com/marketplace/plugins/dragonboat.